At a small trading-software firm, Kofi keeps one copy of Claude Code on a network volume that six build servers mount. He upgraded it at lunchtime from one server, and colleagues working on the other five reported that their sessions crashed.

He had upgraded the npm installation in place with `npm install -g`, which deletes the previous binary. A Claude Code session keeps reading parts of its executable from disk while it works. On storage that several machines share, the upgrade therefore removed the file that sessions on the other machines were still running.

The layout that avoids this keeps each Claude Code version in its own directory. Kofi installs every new version next to the old ones and moves users to it. He also sets `DISABLE_UPDATES`, because an auto-update of an npm installation on one machine would run the same in-place upgrade.